**Side by side: the `auth` array at creation and at rotation (Claude Managed Agents vaults, PHP)**

The same `auth` argument appears on two beta vault calls in PHP SDK 1.0.0+, and comparing them shows what a rotation sends. A vault credential of type `mcp_oauth` holds the tokens for an OAuth-protected MCP server, here Slack's.

At creation, `$client->beta->vaults->credentials->create` gets the full description:

```php
$auth = [
    'type' => 'mcp_oauth',
    'mcp_server_url' => 'https://mcp.slack.com/mcp',
    'access_token' => 'xoxp-...',
    'expires_at' => '2026-04-15T00:00:00Z',
    'refresh' => [
        'token_endpoint' => 'https://slack.com/api/oauth.v2.access',
        'client_id' => '1234567890.0987654321',
        'scope' => 'channels:read chat:write',
        'refresh_token' => 'xoxe-1-...',
        'token_endpoint_auth' => [
            'type' => 'client_secret_post',
            'client_secret' => 'abc123...',
        ],
    ],
];
```

At rotation, for example after a token refresh, the existing credential is changed in place with a shorter array:

```php
$client->beta->vaults->credentials->update(
    $credential->id,
    vaultID: $vault->id,
    auth: [
        'type' => 'mcp_oauth',
        'access_token' => 'xoxp-new-...',
        'expires_at' => '2026-05-15T00:00:00Z',
        'refresh' => ['refresh_token' => 'xoxe-1-new-...'],
    ],
);
```

`'type' => 'mcp_oauth'` is present in both. The top level of the first array has five keys: `type`, `mcp_server_url`, `access_token`, `expires_at` and `refresh`. The rotation repeats four of them and moves `expires_at` a month later. Inside `refresh`, five keys shrink to one, the new `refresh_token`. The inner `type`, `client_secret_post`, belongs to `token_endpoint_auth` and should not be confused with the credential type.

This update call covers vault credentials only. The token on a GitHub repository mounted in a session rotates through `$client->beta->sessions->resources->update`, whose argument is camelCase `authorizationToken`, although the key at session creation is snake_case `authorization_token`.